**The link exists, the response is gone**

The customer shows as linked, but your database has no connection ID or OAuth tokens for them, because the response from `auth.claude.com` was lost to a timeout. What fixes this in Linked billing (beta, part of Claude Platform OAuth) is set by the original request. An app that also wanted a refresh token, through the `offline_access` scope, must link the customer again, since a repeat approval with those scopes returns `invalid_grant`. An app that requested only `billing:attribution` can send the customer through one more approval with it and receive the unchanged connection ID plus a fresh access token.